Every morning Sofia starts her triage agent in Claude Code and pastes the same opening message from a notes file, asking it to go through the failing tests. She wants the agent to begin on its own.

Claude Code 2.1.83, released March 25, 2026, let agents declare `initialPrompt` in their frontmatter, the block of fields at the top of the agent's definition. A declared `initialPrompt` was auto-submitted as the first turn, so nobody had to type or paste it.

Sofia moves her opening message into that field, next to whatever fields the agent's frontmatter already has:

```yaml
initialPrompt: List the failing tests and group them by likely cause.
```

With the field in place, Claude Code submits that text as the first turn, and she continues the conversation from the reply.